**How to rename a custom tool that uses a reserved name in Claude Managed Agents**

Names of custom tools (tools that your application executes) have three restrictions, each enforced with a 400 error. A name can't begin with `mcp__`, can't begin with `ant__`, and can't equal the name of a built-in agent tool such as `bash`, `grep` or `web_fetch`.

An existing agent may already store a tool such as `ant__get_weather`. That agent accepts only an update that sends `tools` without the offending tool, and a new session that would run with it is refused with a 400. To repair the agent:

1. Pick an allowed name, such as `get_weather`.
2. Send an update whose `tools` array omits the `ant__` entry. Updates replace `tools`, so include every tool you want to keep, each with its `permission_policy`; an omitted policy silently resets to the default, `always_allow`.
3. Declare the renamed tool with `"type": "custom"`, a `name`, a `description`, an `input_schema` and, next to the schema, its `permission_policy` object:

```json
{
  "tools": [
    {
      "type": "custom",
      "name": "get_weather",
      "description": "Fetch current weather for a city.",
      "input_schema": {
        "type": "object",
        "properties": {
          "city": { "type": "string", "description": "City name" }
        },
        "required": ["city"]
      },
      "permission_policy": { "type": "auto" }
    }
  ]
}
```

This declaration shows `auto`, which has a consequence for the client. Under `auto`, a call may arrive with `evaluated_permission` set to `ask`. Even when the session tool runner of the Python, TypeScript or Go SDK executes your tools, allowing or denying that call remains the job of your application's event loop. Move to the latest SDK before setting `auto` or `always_ask` on a tool that the runner serves, because an older release can run every call, even a denied one.